**Which tool fits work on a webpage?**

A developer maintaining an agent on Claude Opus 4.6 wants it to carry out a task within a webpage. Migrating to Claude Opus 5.6 adds a tool meant for that kind of job, and the same gain applies to agents coming from Claude Opus 4.7, 4.5 or 4.1. It is called the browser use tool.